To reach the international hiring framework in Anthropic's employment-legal plugin, a user runs either /expansion-kickoff or /expansion-update. Each of these commands loads the underlying reference skill, which a user has no way to call on its own because its frontmatter sets `user-invocable: false`. That skill is named `international-expansion` and lives in the claude-for-legal GitHub repository.